**I used to group the Anthropic cost report by `description`. What's the equivalent on the new analytics endpoint, and how many groupings can I stack?**

The `description` grouping belongs to the legacy `GET /v1/organizations/cost_report` and doesn't exist in the Usage and Cost Analytics API (beta). On `/v1/organizations/analytics/cost` you can split by `cost_type` and `token_type`.

A request takes up to five `group_by[]` dimensions, for example `model`, `workspace_id` or `api_key_id`. The `cost_type` and `token_type` splits are outside that count, so you can use them on top of five others. Any dimension you didn't group by shows up as `null` in the rows. Filters are shared: each one works on `/v1/organizations/analytics/usage` and on `/cost`, so the same filter set can drive both queries.